A refresh token, in the account given by the Zoom plugin's oauth skill (Anthropic's knowledge-work-plugins repository), is the Zoom OAuth token used to obtain new access tokens without the user re-authorizing. It has no single fixed lifetime, because the duration varies by flow, account and app configuration. About 90 days is common for some user-based flows, but the skill warns that this figure should be treated as changeable behavior.